`session.usage` supplies the final cost of a Claude Managed Agents session that paused at its spend cap, arriving immediately before the `session.status_idle` event whose `stop_reason.type` is `budget_reached`. A TypeScript loop can keep the latest one:

```ts
let usage
for await (const event of stream) {
  if (event.type === 'session.usage') usage = event
  if (event.type === 'session.status_terminated') break
  if (event.type === 'session.status_idle' && event.stop_reason.type !== 'requires_action') break
}
```

If the loop ends on `budget_reached`, `usage` holds the event with that cost.